Recordings made publicly available afterward, rather than a live broadcast, were Anthropic's stated plan for the sessions of its May 7, 2026 event in San Francisco. Anthropic said there would be no livestream and that sessions would be recorded for release once the event was over. This plan applied to Code with Claude: Extended San Francisco.